**`computer_toolset_20260801` takes no beta header**

`computer_toolset_20260801`, Claude's computer use toolset, is sent without a beta header. When migrating from an earlier tool version, drop `anthropic-beta: computer-use-2025-11-24` or `anthropic-beta: computer-use-2025-01-24` from your requests. SDK users remove `betas`, which appears as `Betas` in C# and Go, `.addBeta()` in Java and `.add_beta()` in Rust. The Messages API call then goes through the standard client rather than the beta namespace.